A vendor's use of customer data for AI can create regulatory exposure for the customer itself, through EU AI Act deployer obligations, state AI laws, or FTC §5 undisclosed data-sharing exposure (see *FTC v. Humor Rainbow/OkCupid*). For AI products that draft, summarize or analyze, ownership of outputs and their reuse as training examples are also in question. Customer data may go to a third-party LLM from OpenAI, Anthropic or Google, which shows up in the subprocessor list or data flow. Claude raises these points under the saas-msa-review skill in the commercial-legal plugin of Anthropic's claude-for-legal repository.